# `desktopHome` left unset in Claude Desktop v4.29.0

`desktopHome`, a Claude Desktop managed configuration key, changed in v4.29.0 (2026-10-27). From November 10, 2026 (12:00 PM PT, by the device's clock), an unset key opened Unified Claude at the app's next launch. With Cowork on, the key read as `standard`, under which `chatTabEnabled` and `chatAdvancedFileAnalysisEnabled` have no effect. One exception applied: a deployment with Cowork on that set `chatSessionRetentionDays`, without setting `coworkSessionRetentionDays` to the same number of days, kept its current view. Earlier releases were unchanged. A later release, v4.16336.0 (2026-11-03), made the unset key read as `standard` even where `chatSessionRetentionDays` is set.